**Task budgets compared with session budgets**

Task budgets on Claude Platform inform Claude of the number of tokens available for a full agentic loop. Knowing that figure, Claude can plan its work and finish before the tokens run out. Session budgets are a separate feature with a different unit: each one is a hard spending limit in US dollars on a single session, measured at public list prices. The amount of a Managed Agents budget is expressed in cents, so "500" means $5.